**Checklist: Before Deleting Cloud Scheduled Tasks in Cowork or Claude Code**

A team is clearing out old scheduled tasks and still wants the transcripts of past runs. These checks show what the Compliance API can supply and when to collect it.

1. **Build the task inventory elsewhere.** The Compliance API has no endpoint that lists Cowork scheduled tasks or Claude Code cloud scheduled tasks (formerly routines).

2. **Find the Cowork runs.** They appear as remote sessions, which are sessions in the cloud, with the same owner as the task. The `scheduled_task_id` field names the task whose run started each session.

3. **Expect fewer Claude Code runs.** Each run is a Claude Code cloud session, and those are not captured unless they belong to a project in the new projects experience (coverage in beta). The other Claude Code gaps apply to any export: sessions that authenticate with a Claude Console Developer API key, and sessions that go through Amazon Bedrock, Google Cloud, or Microsoft Foundry, are not captured.

4. **Export first.** Removing a task removes the sessions started by its runs, and a deleted remote session cannot be recovered. The same finality applies to chat content deleted by users in claude.ai, content expired by the organization's retention policy, and content deleted through the Compliance API.

5. **Keep your own note of the cleanup.** The Activity Feed, which logs organization events, records nothing when a user creates, edits, or deletes one of these tasks.